**Sequence: from catalog to confirmed stage values in Common Room's roi-attribution skill**

Before the roi-attribution skill of the Common Room plugin can attribute anything, Claude has to locate the Salesforce outcome data. The skill's four tools are `commonroom_get_catalog`, `commonroom_list_objects` for CRM records, `commonroom_query_analytics` for rep actions, and `commonroom_list_action_logs` for per-contact workflow history, the last only where contact actions are enabled. The first two do this preparatory work.

**First, the objects.** The catalog response is large, so Claude takes from it only the `objectTypeId` (`cot_…`) of the Opportunity, the Account and any "Opportunity Contact Role" junction. Event or Task objects, when present, are candidates for meetings. A catalog with no Opportunity object ends the work, since Salesforce opportunities aren't mapped.

**Second, the fields.** Claude lists `CustomField` objects with `entityType` equal to the object's id. On the Opportunity it looks for stage, amount, type, created date and close date, and on the Account for the domain or website field. Lacking a created date, it tells the user that "sourced" timing can't be checked. Field ids are requested in `properties` as `cf_…` and return under `customFields.cf_…`.

**Third, the stages.** Claude filters to the intended opportunity type, because most workspaces are mostly renewals, and reads stages from up to 50 opportunities created in the last 6 months. It repeats `stringListFilter none [stages seen so far]` until nothing comes back, then runs once more on an older window, as stage names drift.

**Fourth, the counts.** Each candidate value is confirmed with `stringListFilter any [value]`, properties `["recordCount"]` and `limit` 1, and the answer is read from `total`.